The OTLP exporter configuration in Kashyap Coimbatore Murali's Claude Code ROI guide sends Claude Code's OpenTelemetry metrics to Prometheus. It enables telemetry, picks `otlp` as the exporter, uses `grpc` as the protocol and points at a local endpoint, all before `claude` is run:

```bash
export CLAUDE_CODE_ENABLE_TELEMETRY=1
export OTEL_METRICS_EXPORTER=otlp
export OTEL_EXPORTER_OTLP_PROTOCOL=grpc
export OTEL_EXPORTER_OTLP_ENDPOINT=http://localhost:4317
claude
```

One more variable is optional. If authentication is required, `OTEL_EXPORTER_OTLP_HEADERS="Authorization=Bearer your-token"` is set as well.